A textbook publisher queues up hundreds of chapters for quiz generation and lets them process in bulk. The editors want a more capable model consulted on the hard chapters, and the finance team wants to see what each chapter cost.

Both needs are covered on Claude Platform, since batch processing supports the advisor tool. That tool (type `advisor_20260301`, in beta with header `advisor-tool-2026-03-01`) lets the executor, the lower-cost model writing the quizzes, ask a higher-intelligence advisor model for guidance. The developer includes it in each request's `tools`.

Every batch item reports its own `usage.iterations` array, so cost can be computed chapter by chapter. Entries with `type: "advisor_message"` are billed at the advisor model's rates, while `type: "message"` entries are billed at the executor's rates. Reading only the top-level `usage` fields would miss the consultations, because those totals contain executor tokens alone.